Noor administers the research division's Claude organization. The dashboard she built with her own credential never shows who signed in, or when the company changed its login rules.

Her company has enrolled in centralized management, in beta on Enterprise plans, so her division is a child organization under a company-level parent. As a child organization admin, she can still create API keys scoped to her own organization. Those keys can't read sign-ins or other parent-level events, such as changes to Require SSO. Reading them takes a key that works across every organization.

Noor can't make that key herself. Child organization admins can't create a cross-organization key, or turn one back on once it's disabled. She asks a parent owner or admin, who creates one on the API keys page at admin.claude.com.